The Task 5 (Report Assembly) reference of the initiating-coverage skill, in Anthropic's anthropics/financial-services repository, lists four mandatory charts for the initiation report. They are revenue by product, drawn as a stacked area chart; revenue by geography, drawn as a stacked bar chart; DCF (discounted cash flow) sensitivity, drawn as a heatmap; and a valuation football field chart. Including all four is one of the reference's success criteria for the report.